The output limit `max_tokens` is spelled `maxTokens` in the Java and PHP SDKs and `MaxTokens` in the C# and Go SDKs. On Claude Sonnet 5.5, thinking counts toward it, and this holds even when the thinking content is not returned in the response. Choose a value that fits the thinking plus the reply. For agentic coding with Claude Sonnet 5.5, the recommendation is 128,000, which is the model's maximum, together with streaming the response.